`amount`, in the body of a call to the Claude API's beta Approve Spend Limit Increase Request endpoint, is the requester's new per-user spend limit. It is a string holding a non-negative integer in minor currency units, not a JSON number.

```json
{"amount": "50000", "period": "monthly"}
```

For an organization billed in USD, the minor unit is the cent, so this body sets a monthly limit of $500.00.